**What `••••••••` means in MCP Inspector request logs**

A row of dots (`••••••••`) in place of a header or body in version 2 of the MCP Inspector marks a credential that is hidden from view and still stored. Switching on **Reveal** displays it, because the log retains every value in the form it was sent. Do not read the dots as redaction or deletion. This masked display is how the Inspector's Network tab handles credential headers and bodies.